**Text block or system message: which is less likely to invalidate thinking?**

*I need to add something after a round of tool results on the Claude API and I'm nervous about triggering a 400.*

They're equal on that score. The preserved-thinking check looks at whether the conversation before a replayed `thinking` block has changed. A `text` block appended after the last `tool_result` of a `user` message and an appended mid-conversation system message are both append-only forms, so the choice doesn't affect it. Choose by who is speaking. On Claude Sonnet 5.5 and Claude Haiku 5.5, the user's words go in the `text` block, since a system message right after a tool result can be ignored as untrusted, while harness notices go in the separate system message.